The Verification Portal enrollment link, which a Claude Platform developer creates for an end customer's user profile, can also be the starting point for zero data retention (ZDR) applications. This applies if Anthropic has told you that your end customers apply for ZDR from this link. ZDR comes with conditions of its own and a status field of its own, so treat it as a separate flow from programs like the Cyber Verification Program.